Anthropic's article "Deploying Claude across financial services," dated May 5, 2026, described where financial services firms were putting Claude to work at that time. It named six areas: research, deal work, underwriting, claims, model reviews, and month-end close. The article also said that most of these firms were running more than one Claude product to cover that work.